The CTO of a ticketing startup watches traffic climb every month. The whole product runs as one large application, and the database picked in the first week no longer suits the way the data is used. Individual functions look tidy, so he struggles to explain to his cofounder why growth is getting harder.

The `tech-debt` skill in Anthropic's Engineering plugin (GitHub repository anthropics/knowledge-work-plugins) files this under architecture debt, one of its six categories of technical debt. Its examples are a monolith that should be split and the wrong data store, and the risk that it lists is scaling limits.

The skill keeps this category apart from code debt, which covers duplicated logic, poor abstractions and magic numbers. The CTO can therefore log two architecture debt items, the oversized monolith and the mismatched database, and cite scaling limits as their risk.